**Prompt caching with Claude on Amazon Bedrock**

Prompt caching is a feature of Claude, used through Amazon Bedrock, that stores the computational work Claude does on messages so that follow-up requests can reuse it. A request that reuses stored work is both cheaper and faster to execute. The benefit has a condition: it appears only when the same content is sent repeatedly. Content that goes out a single time gives a later request nothing to reuse.